**Why Claude Code jumps back to the project directory after `cd`**

Claude's working directory can carry over between Bash commands in Claude Code's main session only while it stays inside the project directory or an additional working directory. Suppose Claude runs a `cd` that finishes somewhere beyond those boundaries. The default response is to put Claude back in the project directory, so later commands don't start from the outside location. The reset is reported at the end of that command's tool result with the text `Shell cwd was reset to <dir>`.